**Reviewing a teammate's Claude Managed Agents config, I see `allow_package_managers` and `allow_mcp_servers`. What does each switch open, and what are they set to if nobody touches them?**

Both are optional fields of the `limited` network policy, and both default to `false`.

- `allow_package_managers: true` permits package registries such as PyPI and npm.
- `allow_mcp_servers: true` permits the MCP server endpoints configured on the agent, with no need to enter them in `allowed_hosts`.

Their reach stops short of the web tools. Neither flag adds a host for `web_search` or `web_fetch`, which under `limited` networking go by `allowed_hosts`. With both flags on and no hosts listed, packages and MCP servers are permitted, yet no search result or page comes back from either tool.